**The `updates` array on `platform_service_account_updated`**

`updates` is an optional array on the `platform_service_account_updated` activity, returned by `GET /v1/compliance/activities` in the Claude API. Each entry has three fields. `type` names the service account field that changed and is `description`, `organization_role` or `unspecified`. `current_value` and `previous_value` are strings holding the new and old values.

```json
{
  "type": "organization_role",
  "current_value": "admin",
  "previous_value": "developer"
}
```